**My Claude Security scan keeps stopping to ask permission. Any way to let it just run?**

Use auto mode in Claude Code. The Claude Security plugin works best in auto mode, because that mode lets the scan proceed without a permission prompt at each step.

This matters because a scan may take a while, so repeated prompts keep you tied to the session. Auto mode doesn't change what happens to fixes afterward: the plugin's patches aren't applied automatically, and you still review them and apply the ones you accept with `git apply`.